**Server handling of MCP elicitation response actions**

The three elicitation response actions in the Model Context Protocol (MCP), specification version 2026-07-28, each call for different handling by the server that asked the user for information. On `"accept"`, the server should process the submitted data. On `"decline"`, it should handle an explicit refusal, for example by offering alternatives. On `"cancel"`, it should treat the response as a dismissal, for example by prompting again later. The server finds the value in the `action` field of the client's response.